Hana is porting a colleague's Python logging loop to TypeScript. The goal is unchanged: print each function Claude calls, then the answer. Copying the class checks line by line doesn't match how the TypeScript messages are read.

In the TypeScript Claude Agent SDK, she inspects the `type` field. Assistant messages have `message.type === "assistant"`, and their blocks sit one level deeper than in Python, at `message.message.content`. Tool calls are blocks with `block.type === "tool_use"`. Inside her `for await` loop over `query`:

```typescript
if (message.type === "assistant") {
  for (const block of message.message.content) {
    if (block.type === "tool_use") {
      console.log(`[tool call] ${block.name}`, block.input);
    }
  }
} else if (message.type === "result" && message.subtype === "success") {
  console.log(`Q: ${prompt}\nA: ${message.result}\n`);
}
```

`block.name` and `block.input` give the tool and its arguments, and `message.result` is the final answer. Failures need a surrounding `try`/`catch`, since a single-shot `query()` throws after an error result.